In Anthropic's legal plugin, the `/review-contract` skill lists five common term and termination problems. They are long initial terms with no termination for convenience, auto-renewal with short notice windows, no cure period for termination for cause, inadequate transition assistance provisions, and survival clauses that effectively extend the agreement indefinitely. As its example of a short window, the skill cites a 30-day notice for an annual renewal.